**Q: New to the browser use tool here. If `type` gets the text "Enter", do I press the Enter key? What's `key` for, then?**

No. In `browser_toolset_20260801` on the Claude API, `type` enters its `text` as a literal string at the current focus, so "Enter" would appear as five letters. Pressing keys is the job of `key`, whose `text` comes in three forms:

- a single key, such as `"Enter"`
- a chord joined with `+`, such as `"ctrl+a"`
- a sequence separated by spaces, such as `"Backspace Backspace"`

`key` also has an optional `repeat` from 1 to 100, with a default of 1. This `key` input presses Backspace four times:

```json
{ "text": "Backspace", "repeat": 4 }
```